# Tabletop exercise: a cleanup script deletes the grants

This drill is for teams that run Enterprise Frontier Safeguards (EFS, in beta) on Claude Models on Google Cloud (Anthropic managed) with a Google Cloud Storage bucket in their own account. Read the scenario aloud and discuss each prompt.

**Scenario.** A script meant to tidy unused permissions removes the grants to Anthropic's accounts on the EFS bucket. Nothing else is touched.

**Prompt 1: What is still in place?** A Google Cloud Storage setup has four customer-created parts: the bucket, an encryption key, custom roles, and grants to Anthropic's accounts. The first three survive, and the key still encrypts the bucket. The grants, however, are the part that lets Anthropic in, so access is gone.

**Prompt 2: Which data depends on this bucket?** On this platform, EFS makes a customer-owned bucket mandatory for Sealed Safety Data, Transcripts (readable copies of prompts and responses), and Safety Cases (the items the team reviews). That is stricter than Claude Platform, where the last two are optional.

**Prompt 3: What might applications notice?** Requests in the affected workspace may be refused until access is restored. The cause is Sealed Safety Data: prompts, responses, and model reasoning encrypted in Anthropic's format. It is the only one of the three data categories whose definition includes model reasoning.

**Prompt 4: Could the workspace fall back to Anthropic-managed storage?** Not for Sealed Safety Data, which EFS requires to be in the customer's bucket.

**Prompt 5: How would a deliberate removal differ?** Customers are allowed to remove Anthropic's access. The supported route is the "Stop using your bucket" procedure, with its steps taken in order.